Enabling usage credits on a Claude Team plan lets members keep working past their seat's usage limit. An Owner or Primary Owner logs in to the Team organization, goes to Organization settings > Usage, and clicks "Enable" in Usage credits. A prompt to pay for credits follows. Next comes the option of auto-reload, set by choosing "Reload when balance reaches" and entering the amount to reload. The owner then sets a monthly spend limit for the whole organization and enables credits either for specific users or for everyone.